**Answering structural questions about a repository**

Questions about a codebase's structure, such as its callers, impact analysis, paths and endpoints, can be answered by deterministic queries against a graph built from the repository. In Claude Code, a request like "index this repo" is one of the intended uses for this. The Cognee Memory plugin does the work through `cognee-code`, which loads the repository into Cognee's code graph and then queries it.